A migration lead moved one old program that appeared to stand alone, and a different program broke the next morning. His call graph, the chart of which program calls which, showed no link between them.

Anthropic's article on COBOL modernization explains such failures through implicit dependencies. Examples are shared data structures, file operations that create coupling between modules, and initialization sequences that affect runtime behavior. They do not show up in static analysis because they involve data shared through files, databases or global state. The article calls them exactly what makes COBOL modernization risky. This is why Anthropic says automated discovery matters: AI reads the whole codebase, maps beyond simple call graphs, and finds these hidden relationships before they cause problems during migration.